New commits can bring new security findings, and a team wants to see them soon enough to remediate them quickly. In Claude Security, which Enterprise plan users can access in beta, the arrival of new commits triggers an efficient scan, and anything new that the scan finds is brought to the team's attention. The name for this commit-triggered behavior is Continuous Scanning.